**Filing a report with Anthropic about one odd API call: is a timestamp enough?**

*A single Claude API call from our Java backend misbehaved. I planned to send the time it happened and the prompt. Is there a better identifier?*

Include the request ID in your report. It is the value of the `request-id` response header. The Anthropic Java SDK exposes it through the `requestId()` method, which is available when you use raw responses, meaning calls made through `withRawResponse()`:

```java
HttpResponseFor<Message> message = client.messages().withRawResponse().create(params);
Optional<String> requestId = message.requestId();
requestId.ifPresent(id -> System.out.println("request-id: " + id));
```

Here `client` is your `AnthropicClient` and `params` holds the message parameters. Store the ID when you make the call so that you have it if you later report that request.